DCF sensitivity analysis is something the initiating-coverage skill's valuation reference, in Anthropic's financial-services repository, says to perform always on key variables. It lists four checks:

1. A two-way sensitivity table of WACC (weighted average cost of capital) versus terminal growth rate.
2. Revenue growth scenarios in Base, Bull and Bear cases.
3. Margin assumptions, as operating leverage scenarios.
4. Terminal multiple sensitivity, if the exit multiple method is used.